# How Claude Desktop reports an EDR sensor install

An organization can run an endpoint detection and response (EDR) sensor inside Claude's virtual machine (VM). When it does, Claude Desktop tells the organization's OpenTelemetry collector how the sensor's install went. The report is made each time the VM starts, and it travels on the `claude-desktop` stream.

A single start produces at most one record, and the feature has only two event types:

| Event | Severity | Condition |
| - | - | - |
| `lam_vm_edr_extension_install_completed` | `info` | The VM says the package's `install.sh` exited with code 0, and Claude Desktop accepts that report. |
| `lam_vm_edr_extension_install_failed` | `error` | The run finished in any other way. |

If the cause of a failure persists, the failed event comes back at every later start.

The `otlpDesktopLogLevel` setting decides whether these records reach the collector. Any level other than `off` delivers both events, and that includes the default level, `error`, even though the completed event has `info` severity. Releases before Claude Desktop 5.1231.0 behave differently: on those, the completed event is delivered only at `info` or `debug`.

Both events are statements made by the VM, and neither proves that a sensor is protecting a device. A completed record establishes one thing, that the script exited 0 during that particular start. It doesn't describe what the script did, and it doesn't show that the sensor is still running. Most of the attributes on a record are supplied by the VM about itself, so anyone with root in the VM can report any value.